Your internal organization should stay out of Anthropic's Verification Portal for now if you offer Enterprise Frontier Safeguards (EFS) to your customers. Don't open the portal from that organization, and don't switch to it once you're inside the portal. Either action can block the link until the internal organization has been linked to the organization that serves your customers.